A Claude Security scheduled scan in GitHub Actions can fail because of who last edited the workflow's `cron` line, since GitHub usually runs the schedule under that identity. When the last editor is an app rather than a person, a merge queue for example, the job does not succeed until the app is named in the action's inputs. The input for this is `allowed_bots`, and the sample workflow's example value is `github-merge-queue[bot]`.